Claude Sonnet 5.6, Claude Sonnet 5.5 and Claude Sonnet 5 each cost $2 / MTok for base input and $10 / MTok for output on the Claude API, where MTok means one million tokens. Prompt cache writes are also equal across the three: $2.50 / MTok for the 5-minute cache and $4 / MTok for the 1-hour cache. Cache hits, which read a cached prompt prefix, cost $0.10 / MTok on Sonnet 5.6 and Sonnet 5.5 but $0.20 / MTok on Sonnet 5.